The CA fingerprint check for a Claude Enterprise MCP tunnel, which follows setup token revocation, has to include all installs of the tunnel: running ones, stopped ones, and any that share a cluster or host. Print each certificate authority (CA) fingerprint using the install's own name and cluster context on Helm, or its own deployment directory on Docker Compose. A host that was added later uses its first host's CA.